Because every criterion is scored independently, a vague one yields a noisy evaluation. A developer who wants an agent to deliver a CSV should therefore prefer a statement like "The CSV contains a price column with numeric values" over a general wish like "The data looks good." Such statements are collected in a markdown document describing per-criterion scoring, which the grader applies to the finished artifact. That document is the rubric, and Claude Managed Agents (beta) requires one whenever an outcome, a target result for a session, is defined.